A contributor to claude-tag-plugins can keep a communication outside the contributor agreement's definition by conspicuously marking it, or otherwise designating it in writing, as "Not a Contribution". Without that marking, electronic, verbal, and written communications to Anthropic or its representatives are covered, including those on mailing lists, source code control systems, and issue trackers managed by Anthropic or on its behalf to discuss and improve its products. The Individual Contributor License Agreement v2.2 counts such communications as "submitted".